**Dialogue: the stack is gone, but old versions will not delete**

Priya had read "Stop using your bucket" in Anthropic's documentation and deleted her team's Enterprise Frontier Safeguards (EFS) CloudFormation stack. She then tried to empty the customer-held Amazon S3 bucket.

**Priya:** Permanent deletes under `slab/` are refused, and I'm an administrator.

**Tom:** The bucket policy is retained when the stack is deleted. `NobodyHardDeletesSlabVersions` is still there, and it denies `s3:DeleteObjectVersion` to principal `"*"` on `slab/` and `safeguards-data/slab/`. To empty the bucket, remove that statement first.

**Priya:** Then how did old versions ever disappear from those folders?

**Tom:** Lifecycle rules remove versions even while the statement stands. It blocks requests only.

**Priya:** So Anthropic's roles never hard-deleted there either?

**Tom:** They couldn't. Of ingest, read, maintenance, media-erasure and verify, just two held that action. Media-erasure had it for `media/` and `safeguards-data/media/`, and verify had it for `verify/` and `safeguards-data/verify/`. Maintenance could soft-delete with `s3:DeleteObject`, while ingest and read had no delete grant.

**Priya:** I'll make a role called `anthropic-efs-cleanup` for the job.

**Tom:** Pick another name. `OnlyThisStacksAnthropicRoles` denies `s3:*` on the bucket and its objects to `anthropic-efs-*` roles unless they match `anthropic-efs-${RoleDigest}-*` in this account. Adding a path won't help, since `NoAnthropicRoleUnderAPath` refuses anything matching `role/*/anthropic-efs-*`. Your own roles should have `anthropic-efs-` in neither name nor path.

**Priya:** Anything else that could stop the cleanup script?

**Tom:** A connection without TLS. `RequireTls` denies the request when `aws:SecureTransport` is `"false"`.